"Where do I even begin?" asks Tunde, a junior backend developer whose team lead told him to get better at working with AI tools. He cares about speed, but he also does not want to be careless or cut ethical corners.

The resource that fits is "AI Fluency: Framework and foundations" in Claude Academy. It appears under "Start here" in the "Collaborating with AI" collection, so it suits a newcomer like Tunde. It teaches people to collaborate with AI effectively, efficiently, ethically, and safely, which covers both of his concerns. It does so using the 4D framework, whose four parts are Delegation, Description, Discernment, and Diligence.